A training coordinator named Luis is preparing a briefing for new staff who use Claude Desktop connected to Claude for Government. He has three requests on his list and is unsure which add-on answers each. One person wants Claude to reach the agency's Microsoft 365 mail, another wants it to format meeting minutes the same way every week, and a third wants several routines delivered together.

The first request calls for a connector, because a connector lets Claude reach another service. The second calls for a skill, which teaches Claude one task the user's way and is set up once and then reused. The third calls for a plugin, since a plugin packages skills and commands.

Luis can send all three people to the same spot: **Plugins** in the sidebar, which earlier versions of the app call **Customize**.